**Q: Which rubric files score lesson differentiation in k12-teacher-skills?**

Two files do, both in `k12-lesson-differentiation/rubrics/` within the `evals` directory of the GitHub repository anthropics/k12-teacher-skills. The first, `differentiation.csv`, contains the tiered differentiation criteria. The second, `clarifying_question.csv`, is a scorer for the model's clarification behavior. These rubrics score differentiation outputs such as those of the `k12-lesson-differentiation` skill, which adapts an existing lesson into tiered versions (below, at and above proficiency level) and for specific student needs while keeping core content consistent across tiers. To judge the tiers, use `differentiation.csv`; to judge how the model handled clarification, use `clarifying_question.csv`.